**We enabled the Compliance API on Claude Platform on AWS. Now I need to generate an Admin API key to read the Activity Feed, correct?**

No key is involved. A Claude Platform on AWS organization creates neither of the Compliance API's two key types, so you don't make an Admin API key or a Compliance Access Key. Setup ends once the Compliance API is enabled. To read the Activity Feed, authenticate with AWS credentials, and make sure the calling principal has the `ListComplianceActivities` IAM action. That action is different from `UpdateComplianceSettings`, which is the one needed for enablement. Creating an Admin API key after enablement is the path for standalone Claude Console organizations on the Claude API.